**The `tool_removal` block**

A `tool_removal` block, which is in beta, removes a tool partway through a conversation with Claude Sonnet 5.6. It is the recommended alternative to leaving the tool out of the request. Dropping a tool from a Messages API request mid-conversation counts as an edit to earlier turns, and such edits can return errors. Even when the drop returns no error, Claude Sonnet 5.6 might keep calling the tool.